Amazon Bedrock stands apart from the other platforms that support memory stores, the beta Claude Managed Agents feature for memory across sessions. Its memory store requests carry the beta header `managed-agents-2026-04-01`. The remaining three supported platforms, namely the Claude API, Claude Platform on AWS and Claude Models on Google Cloud (Anthropic managed), all take `agent-memory-2026-07-22` for memory store calls.